The Klue connector for Claude, a competitive intelligence connector in the Claude marketplace, has four tools devoted to battlecards. They cover the operations extract, create, update and delete:

```
klue-cards_extract_battlecards
klue-cards_create_battlecard
klue-cards_update_battlecard
klue-cards_delete_battlecards
```

Although these tools act on battlecards, their names start with `klue-cards_`, the same prefix that Klue's tools for cards use.